An engineering manager reading the oncall plugin's files finds two sets of guidance on how graphs should look and wonders which one Claude follows during an outage.

The charts reference of claude-tag-oncall, Anthropic's plugin of oncall skills for @Claude Tag, settles the order. It treats a chart in an incident thread as "evidence, not decoration", and fixes three shapes (time chart, volume graph, ingress/egress graph) so every incident gets the same readable pictures. The built-in `dataviz` skill still governs form and colour for ordinary charts. For the three fixed shapes, the charts reference wins where the two differ.

Neither file decides whether a figure appears. That belongs to the skill that loaded the reference. Its rules, such as `incident-investigate`'s "Only what's important" test, figures in their own messages and "How to actually make one", still decide whether, where and how a figure posts.